The Microsoft Foundry inference provider in Claude Desktop on 3P signs in at `login.microsoftonline.com` whichever flow it uses. The device-code and browser flows go to that host, just as the OS identity broker does. GCC High and DoD tenants sign in at `login.microsoftonline.us`, and selecting a different Foundry sign-in flow doesn't change the host for them.